**Verification versus committed tests in the Claude Fable 5.1 scope prompt**

Anthropic's scope prompt lets Claude Fable 5.1 check its work by any means while restricting which tests land in the repository. Throwaway checks are unrestricted but never promoted to permanent files, and committed tests have conditions and a size guide:

```text
Verify your work however you like; scratch scripts and quick checks need not be kept. Commit tests only where the task asks for them or this repository already keeps tests for this kind of change, sized like the neighboring test files — roughly one focused test per stated behavior — and don't turn scratch checks into additional permanent test files.
```